**Q: I'm new to self-hosted Claude Code runners. Do I have to pass the session token to the decode command myself, or does it find it somewhere?**

You usually don't have to pass it. The `self-hosted-runner decode-token` subcommand, used in Claude Code self-hosted environments (public beta, Team and Enterprise plans), looks for the token in three places, in this order:

1. A positional argument
2. The `CLAUDE_CODE_SESSION_ACCESS_TOKEN` environment variable
3. Piped stdin

Every session in a self-hosted environment receives its signed token in that environment variable, so a wrapper script inside the session can run the command with no argument:

```bash
"$CLAUDE_RUNNER_CLAUDE_BIN" self-hosted-runner decode-token
```

`CLAUDE_RUNNER_CLAUDE_BIN` holds the path to the runner's own binary. Mind the order when inspecting a different token: a positional argument comes ahead of the variable, and the variable comes ahead of stdin.